**Q: New to CircleCI here, and my YAML config keeps tripping me up. Am I right that Claude can check it for me through the CircleCI plugin?**

You are right. For configuration work, the CircleCI MCP Server (the remote server, hosted by CircleCI, that connects Claude to your CI/CD pipelines) can act as a config helper. It assists with validating and troubleshooting your `.circleci/config.yml` setup. The server's list of tools includes one called `validate_config`. In practice you ask Claude about your configuration in conversation, for example whether it is valid or what might be wrong with it, with no terminal required.